**Quiet runs still take up a slot**

A Claude Managed Agents session (beta) can look inactive and yet have no room for a new workflow run. The limit on runs open at once, 10 by default, includes those that are idle. An attempt to start one more is turned down by the server, and both sides hear about it: the agent's tool call comes back with an error, while the client receives a `workflow_run.error` event carrying the `error.type` value `max_workflow_runs_error`.